A question about the `server.json` schema for Model Context Protocol (MCP) servers, about the specification of the registry API, about the running registry service, or about the sub-registries that spread MCP server metadata onward has one owner in each case. All four areas belong to the same body under its charter, and that body is the MCP Registry Working Group.